A pull request at a bike-courier company disables automated review on the agent server with a two-line settings change. The reviewer notices that the route-notes agent is still stopped from an earlier check and asks whether someone can restart it after the merge.

On self-hosted Claude Managed Agents, the order has to be the reverse. The change in question turns off risk detection on the server:

```
risk_detection:
  serve: false
```

Once this setting is applied, the console can no longer resume agents that were paused. Any paused agent that should run again must be resumed first, which an administrator does by clicking **Resume** on the agent's page. Resuming doesn't bring back the sandboxes that the pause ended.

So the reviewer holds the merge, an administrator resumes the route-notes agent, and then the team sets `serve: false` under `risk_detection` and applies the change.